## Tutorial: a TypeScript entrypoint for per-session sandboxes with memory

Goal: run every self-hosted Claude Managed Agents session in a fresh container that mounts its memory stores. Stores require the Python, TypeScript or Go SDK worker, and they aren't offered for self-hosted sessions on Claude Platform on AWS or Claude Models on Google Cloud (Anthropic managed).

**Step 1: split the jobs.** The host claims work, using `ant beta:worker poll --on-work` or the SDK poller. The container serves one claimed item. Build its image around `EnvironmentWorker` rather than `ant beta:worker run`, since the CLI worker doesn't mount stores.

**Step 2: hand over the secret.** The `--on-work` script runs once per claimed item and receives that item as JSON on stdin. The CLI leaves `ANTHROPIC_WORK_SECRET` unset, so extract and forward it:

```bash
#!/bin/bash
ANTHROPIC_WORK_SECRET="$(jq -r '.secret // empty')"
export ANTHROPIC_WORK_SECRET
exec docker run --rm \
  -e ANTHROPIC_SESSION_ID -e ANTHROPIC_WORK_ID -e ANTHROPIC_ENVIRONMENT_ID \
  -e ANTHROPIC_BASE_URL -e ANTHROPIC_WORK_SECRET \
  my-sdk-worker-image
```

Never log the secret, and keep `ANTHROPIC_ENVIRONMENT_KEY` out of the container. Running on the secret alone needs TypeScript SDK 0.125.0 or later.

**Step 3: serve the item.** With `client` as your SDK client:

```typescript
const controller = new AbortController();
process.once("SIGTERM", () => controller.abort());
process.once("SIGINT", () => controller.abort());

await new EnvironmentWorker({
  client,
  workdir: "/workspace",
  signal: controller.signal,
}).handleItem();
```

`handleItem()` is called empty because the session, work and environment IDs and the secret all come from the forwarded variables. The secret can alternatively be supplied as `workSecret` (`work_secret=` in Python, `WorkSecret` in Go).

Aborting the `signal` is how TypeScript cancels the worker, which lets a stopped container still upload changed memories. Python cancels the task running `run()` or `handle_item()`; Go cancels the context.